A `404` after an attempt to unblock a connector can mean that there was no block to remove, either because the connector is not blocked at all or because an earlier call already removed its block. Delete Connector Request Block, the Claude API method `DELETE /v1/organizations/connector_request_blocks/{directory_connector_id}`, responds this way in both situations. A request that lacks the header `anthropic-beta: ce-connectors-2026-09-16` also gets `404`. The method belongs to the Connectors API, a beta for Claude Enterprise organizations without HIPAA readiness enabled.